The `scope_id` argument of `client.beta.files.list` in Anthropic's Python SDK takes a Claude Managed Agents session ID and returns the files associated with that session. Among them are the files the agent wrote to `/mnt/session/outputs/`. The call also passes the beta identifier `managed-agents-2026-04-01` in `betas`, and the entries are found in the response's `data` attribute.

```python
files = client.beta.files.list(
    scope_id=session.id,
    betas=["managed-agents-2026-04-01"],
)
for f in files.data:
    print(f.id, f.filename)
```